**How to review a package from `supplier-quote-request` before releasing it**

The `supplier-quote-request` skill in Anthropic's Claude for Manufacturing plugin assembles an RFQ package (a request for suppliers to quote a part), and the buyer releases it after Step 8. A buyer can check four things at that point.

1. **Confirm that the revision cleared.** Claude compares the revision in the drawing's title block, not its filename, with the ERP item master. If the two disagree, the skill hits a hard stop and reports both revisions with their sources. It does not pick one, since a controlled-document question has an owner.

2. **Work through the list of missing items.** Step 7 names every element of a complete package that could not be located, saying what it is, why it matters and where it should have come from. The skill calls this list its most-used output. Each entry should be actionable without further investigation, as in "no material specification found; the drawing title block references SPEC-QS-114 which is not in the library" rather than "material spec missing."

3. **Read the status of each candidate supplier.** Candidates come from three places: the `### Approved suppliers` table in the `## Plant context` configuration, matched on commodity with the match stated; ERP vendors that fit the commodity; and the incumbent, included for comparison. Each candidate shows its requalification path. Any vendor absent from the approved table is listed as *not confirmed approved*.

4. **Look for a single-source flag.** When exactly one approved supplier exists, Claude flags it loudly. The skill treats this as the finding and regards it as usually more urgent than the package in which it appeared.

Once the buyer releases the package, Steps 9 to 13 follow, from email drafts through to a recommendation, often across several conversations.